**Q: My guess is that with Meridian Connector for Xero I'd have to explain each client's quirks from scratch every time we run a job. Is that how it goes?**

Not according to its listing in the Claude plugin marketplace. Meridian Connector for Xero is described as working across a firm's authorized Xero clients with two things that persist: reusable checklists and client-specific context. The listing says that progress and client-specific instructions are kept available for the next run, and that the team can review that progress and reuse it. A firm that delegates a client's month-end close to Meridian Starter from Claude or Cowork would therefore have that client's instructions and earlier progress at hand the next time the work comes up.